# The Claude Agent SDK recipes: a survey

The Claude Cookbook at platform.claude.com/cookbook teaches the Claude Agent SDK through complete example agents. Three of them date from September 2025. "The one-liner research agent" performs autonomous research with WebSearch, and its description calls the toolkit the Claude Code SDK. "The chief of staff agent" moves to multi-agent systems and covers subagents, hooks, output styles, and plan mode. "The observability agent" connects agents to external systems through MCP (Model Context Protocol) servers, with GitHub monitoring and CI workflows as its subject.

A February 2026 recipe, "The site reliability agent," gives an agent read-write MCP tools. It builds an incident response agent that handles diagnosis, remediation, and post-mortem documentation autonomously.

Two recipes from March 2026 deal with the application around the agent. "Building a session browser" works with Agent SDK sessions stored on disk. It shows five operations on them (list, read, rename, tag, and fork) and uses them to build a conversation history sidebar, with no transcript parser to write. "Migrating from the OpenAI Agents SDK" is for teams that already have an app on that framework. It follows a single expense-approval agent and maps each primitive, namely tools, guardrails, sessions, and handoffs, onto the Claude Agent SDK.

Sessions therefore appear from two angles. A developer who is porting an existing app meets them as one of four primitives to translate, and a developer who is building a history interface meets them as on-disk records to browse and fork.